Turning a future dispute into a change order both sides already accepted takes one step: putting the pricing assumption where the customer reads it and naming what happens if it fails. A job priced on ladder access, for example, should state the added charge if a crane or lift is needed. Mentioning the assumption to the owner and leaving it out of the document protects no one, since it becomes the owner's problem the moment it proves wrong. Claude receives this instruction from the gotchas file of the proposal-builder skill in Anthropic's Small Business plugin.